**Accepted in a benchmark, yet still able to fail**

An edit that went through in testing is not guaranteed to go through elsewhere on the Claude API. In October 2026, Anthropic's cache-cost requests changed the system prompt while returning a prior thinking block, with no value set for `prefix_mismatch_behavior`, and the API allowed the failing blocks. On Claude Haiku 5.5, Claude Sonnet 5.5, Claude Opus 5.5, and Claude Fable 5.1, an identical edit can be refused with a 400 error. The mechanism behind that refusal is the prefix check on thinking blocks.